# Four mistaken assumptions about thinking titles

Thinking titles are a beta feature of Claude's Messages API. While the model thinks, it streams short status lines that describe the task at hand. The assumptions below sound reasonable and are wrong.

**"It qualifies for zero data retention, so it qualifies for HIPAA too."** The statuses differ. Titles are eligible for zero data retention, subject to restrictions for Covered Models, and they are not eligible for HIPAA. Both statements describe `/v1/messages` calls that set `display: "titles"`.

**"A HIPAA-enabled organization is safe as long as it avoids the `"titles"` value."** The trigger is the header. Any request from a HIPAA-enabled organization that includes `thinking-display-titles-2026-12-01` comes back with a 400 error. Such an organization has to leave the header off and also pick a display value other than `"titles"`.

**"An agent built with Managed Agents can turn titles on in its configuration."** No option exists for this. Titles are selected through `thinking.display`, and an agent lacks the `thinking` field altogether. Session events are the way to track what an agent is doing.

**"Every Mythos model gets titles on `bedrock-runtime`."** Amazon Bedrock's `bedrock-runtime` endpoint names two Mythos models for the beta, Claude Mythos 5.2 and Claude Mythos 5.1. Claude Mythos 5 and Claude Mythos Preview are absent from its list. On the Fable side, the endpoint includes three models: Claude Fable 5.2, Claude Fable 5.1 and Claude Fable 5.